A queued tool confirmation can still be dropped in Claude Managed Agents (beta), which leaves a gap between approving a custom tool call and being cleared to execute it. A C# client bridges the gap by storing the approved call under its ID, sending the confirmation, and continuing to read the stream. Execution happens when the server echoes back a `BetaManagedAgentsUserToolConfirmationEvent` that has `Result == "allow"` and a `ProcessedAt` other than null.

```csharp
// Cases of switch (e.Value). Approve, Confirm and Run are your functions;
// approved is a Dictionary<string, BetaManagedAgentsAgentCustomToolUseEvent>.
case BetaManagedAgentsAgentCustomToolUseEvent call when e.EvaluatedPermission?.Raw() == "ask":
    bool allowed = Approve(call.Name, call.Input);
    if (allowed) approved[call.ID] = call;
    await Confirm(call.ID, allowed);
    break;
case BetaManagedAgentsUserToolConfirmationEvent echo when echo.ProcessedAt != null:
    if (approved.Remove(echo.ToolUseID, out var confirmed) && echo.Result == "allow") await Run(confirmed);
    break;
```